Clear thinking, structured problem decomposition and effective collaboration with AI are becoming the competitive advantages in building software, Anthropic argued in November 2025, as the older barriers of technical expertise, team size and development time recede. It drew this conclusion from three Y Combinator startups that build with Claude Code: HumanLayer, which codified context engineering practices; Ambral, which tackles customer success with a lean founding team; and Vulcan Technologies, whose non-engineer founders won government contracts.